The Webex Suite MCP, listed in the Claude marketplace as Webex for Claude, covers meetings through simple requests to Claude. A user can view upcoming and past meetings, check who attended and what their status was, and create or update a meeting. Meeting summaries, recordings and transcripts are available the same way. One of the listing's example prompts is "Schedule a 30-min call with my team on Friday at 2pm."